Teddy Ho, Principal Product Manager at the real estate software company AppFolio, gave an estimate of how much of a property manager's day goes to communication. According to Ho, property managers spend up to half their workday on communications with residents, owners, and vendors. The figure appears in Anthropic's case study of AppFolio's use of Claude in Amazon Bedrock.